**Q: I assumed that the signaling URL Zoom sends to an RTMS bot stays valid indefinitely, so an instant close after the handshake can't be about the URL. Is that correct?**

No. The signaling URL has a short TTL (time to live), according to the RTMS Bot guide in the partner-built Zoom plugin. When the connection closes immediately after the signaling handshake, the guide tells you to check that this URL hasn't expired. The URL reaches the bot in the `meeting.rtms_started` webhook, which Zoom sends when RTMS (Real-Time Media Streams) starts.

For the same symptom, the guide also says to verify that `WEBHOOK_SECRET_TOKEN` matches the configuration in Zoom Marketplace. Its other handshake checks are the HMAC signature generation and the freshness of the timestamp.